On a company-managed Windows laptop, a QA engineer named Luis tries to push a long task into the background so he can keep working. Claude Code answers with this:

```text
Couldn't reach the background service (spawn background service: EUNKNOWN: unknown error, uv_spawn) — run 'claude daemon status'
```

The error appears when a background session is started with `/background` or `claude --bg`. On some accounts the message says `daemon` in place of `background service`.

`EUNKNOWN` means Windows refused to start a program and returned an error code that has no standard name. The usual trigger is a software restriction policy, such as Group Policy or AppLocker, blocking the program being started. If an npm install was replacing the Claude Code binary, Luis retries once it finishes. Otherwise, on v2.1.212 or later, he asks his Windows administrator whether a policy blocks the Claude Code executable.